**Q: What breaks if I take my Claude self-hosted sandbox setup to Claude Platform on AWS?**

Self-hosted sandboxes are in beta on the first-party Claude API and Claude Platform on AWS only; Amazon Bedrock, Google Cloud Vertex AI and Microsoft Foundry don't support them. On Claude Platform on AWS, review three things:

1. **Worker credentials.** Console environment keys don't work there. The worker authenticates with IAM/SigV4 or an AWS-Console API key, plus `AnthropicSelfHostedEnvironmentAccess`.
2. **Memory stores.** Sessions on self-hosted environments cannot attach them.
3. **Listing work.** The list endpoint below is not supported, though the other work endpoints are.

```
GET /v1/environments/{id}/work
```